**Scope of a Claude Tag channel removal**

Claude Tag channel removal acts on the data that Claude Tag holds for one Slack channel. That data includes the channel's settings, its sessions, and its memory, and removal deletes them. Slack is outside the operation's reach: the channel isn't deleted, archived, or changed, and neither is any message in it. The operation belongs to the Claude Tag API, a beta that only Claude Enterprise organizations can use.